**Q: Is there anything from Zoho that I can add to Claude for getting an app online?**

Yes. Catalyst by Zoho is listed in the Claude marketplace as a plugin that can be added to Claude, and its listing page has an "Add to Claude" button. The tagline on the listing is "Build, deploy and host apps." Catalyst by Zoho is described there as a full-stack development platform for building web applications, APIs, automation workflows, and AI-powered software. For getting an app online specifically, the listing names deploying applications among the tasks that the plugin makes easier, next to creating backends and managing databases and storage.